**About 1 MiB is the ceiling for transcript strings**

Roughly 1 MiB is the server maximum for a string in a Compliance API local session transcript (Claude Enterprise). `text` blocks are always held to it, with `"truncated": true` when they reach it, and there is no way to lift that limit. Tool inputs and tool results stop much earlier, at 10,000 bytes, unless the request asks for more. Asking above the ceiling yields the ceiling, `-1` requests it directly, and `0` draws a 400 Bad Request. The two parameters that take these values are `tool_use_input_max_bytes` and `tool_result_max_bytes`.